**List of RBAC field renames in the Claude Admin API?**

Doing the `2026-10-21` upgrade on our access-review tool. It reads groups, group members, and roles. Are both old and new field names returned during a transition?

**Answer:** No. On Claude API version `2026-10-21`, Admin API responses leave out the old names, so your tool has to read the new ones. Three renames affect RBAC (role-based access control) responses:

| Resource and endpoints | Old | New |
| --- | --- | --- |
| RBAC groups: create, list, retrieve, update | `roles` | `role_ids` |
| RBAC group members: list, add, and the response to removing a member | `group_id` | `rbac_group_id` |
| RBAC roles: list, retrieve | `name` | `display_name` |

The removal response is easy to overlook if your tool logs which group a member left.